**Q: I'm building a help-desk style agent in the Agent SDK workshop's freeform breakout. I assumed customers and tickets go in one file. Is that right?**

No, they are split. The `support` tool category in the freeform breakout of Anthropic's Agent SDK workshop (anthropics/agent-sdk-workshop) uses two files, `customers.json` and `tickets.json`, both placed in `02-breakouts/freeform/data`. Customer records go in `customers.json`, which is a JSON array of this shape:

```json
[{"id": "C-...", "email": "...", "name": "...", "plan": "...", "status": "...", "notes": "..."}]
```

Every customer `id` starts with the prefix `C-`. The remaining fields are `email`, `name`, `plan`, `status` and `notes`, all strings. Tickets live in the second file, where each one has a `customer_id` field that carries the same `C-` prefix.